The buyer's concerns about pricing never came up on a call; they arrived in a written message two days after the meeting. A new account executive who inherits the deal would miss them if he only reviewed recorded conversations. The Claap plugin for Claude addresses that gap because Claap syncs emails as well as recording calls. Through the plugin, Claude can answer questions across email too, so deal context is not limited to what was said out loud. The executive can ask Claude about the deal and have the written exchanges included alongside the calls. Among the plugin's tools is `get_email`, listed next to recording tools such as `get_recording` and `get_recording_transcript`.